# How to start an SSH session in Claude Desktop's Code tab

An SSH session lets the Code tab of Claude Desktop run Claude Code on a remote machine that you manage. These steps cover what to check first and how to open the connection.

**Before you begin**

- Check your plan. SSH sessions are available on the Pro, Max, Ultra, Team, and Enterprise plans.
- Choose a remote machine that you trust. Claude Code signs in and runs commands on that machine as you, so SSH sessions are meant for trusted machines.

**Steps**

1. Go to the Code tab in Claude Desktop.
2. Find the environment selector, which is the control under the prompt box, and open it.
3. Select **Add SSH connection**. The option may be listed under **Other machines**, so look there if you do not see it at first.
4. Pick a folder on the remote machine.

**What to keep in mind afterward**

The folder in the last step is on the remote machine, which is where Claude Code runs during an SSH session. The commands that Claude Code issues in the session also run on that machine, and they run under your identity. Anthropic points users to its docs for more details about SSH sessions.